**What tools can Claude touch when it runs through Claude Code Action? Fixed list or not?**

The list is not fixed. Claude Code Action, which runs Claude Code on GitHub pull requests and issues, gives Claude access to GitHub APIs and to file operations. Beyond those two, additional tools can be enabled via configuration. The project's README calls this feature "Flexible Tool Access". The Configuration guide in the anthropics/claude-code-action repository covers MCP servers, permissions, environment variables, and advanced settings.